Two credentials or five: the number a Zoom Team Chat developer must collect depends on the API in use. Client ID and Client Secret are required either way. Three more, the Account ID, the Bot JID and the webhook Secret Token, are marked in the Zoom plugin's team-chat setup guide (Anthropic's knowledge-work-plugins repository) as unnecessary for the Team Chat API. The API that requires all five is the Chatbot API.